**Building the GUID list for our Inference hooks label rule. Are top-level labels enough, and where do I look them up?**

Top-level labels alone will miss files. A file names only the Microsoft Purview label that was applied to it, so a document carrying a sublabel is identified by that sublabel, not by its parent. Your AI security server matches each `label_id` in a `found` file frame against your blocked GUIDs, which means every sublabel you want blocked needs its own entry. Microsoft's guide [Create and configure sensitivity labels and their policies](https://learn.microsoft.com/purview/create-sensitivity-labels) shows how to list the labels. After building the list, test it with files your organization labeled. This applies to file checks, a beta feature of Inference hooks for Claude Enterprise organizations.